Claude Code through Amazon Bedrock is outside what the Claude Enterprise Analytics API returns. The API provides organization-wide engagement, adoption, and cost data for Claude Enterprise organizations, and Claude Code is among the products it covers. For usage that goes through Amazon Bedrock, however, it returns no Claude Code activity. This is a known limitation of the API.